The Early Reachability Audit in the Claude Security plugin measures its results as entry points, lines of code (LoC) before each boundary (absolute and as % of core, with "core" defined), items per boundary and intent class, state-ordering findings by shape, and unintended-early and boundary-bookkeeping findings by boundary. Every finding must be confirmed by a clean agent, which is given the claim and its coordinates but never the auditor's trace or notes. Refuted and unresolved items are recorded separately and excluded from all counts.